**Everyone is blocked and no culprit is marked**

All members of an organization see the same comment notice in claude.ai, a reload has not removed it, and nothing on screen singles out a faulty comment. This pattern fits one stored comment that cannot load. Because the Security posture page fetches an organization's comments together, a single unloadable one produces the "couldn't be loaded" message for every member, and the page does not identify it.